**Q: I run a small editorial team, and we keep arguing about what to spend our time on. If we used the content investment skill in the Search Console Skills plugin from Automations.app, would it go by Search Console opportunity data alone?**

No, that is one of four inputs. The skill is named `sc-content-investment-brief`, and it builds an editorial investment queue. The plugin's Claude marketplace listing names what goes into that queue: Search Console opportunity evidence, business relevance, effort and measurable acceptance criteria. Relevance to the business and the work required are therefore used along with the search data.